The browser session, its downloads, and any uploaded files stay in your environment while Claude works on a website. Your code performs every click and page load; Anthropic performs none of them. Page content that you return in tool results travels as part of the API request, and Anthropic keeps it no further than standard API handling provides. This division of work is what "client-side tool" means for the browser use tool on Claude Platform.